# How to run the daily Security posture check with the Claude Compliance API

This procedure compares the attestation activities you have stored from the Activity Feed with what the Security posture endpoint currently returns.

**Before you start.** Use a Compliance Access Key that covers the organization. Give it `read:org_audit`, or give it both `read:compliance_org_data` (endpoint) and `read:compliance_activities` (Activity Feed).

1. Wait for today's daily re-read of the feed to complete. Starting earlier leaves late activities out of the comparison.
2. Call List organizations and collect the `uuid` of each linked organization.
3. Call the Security posture endpoint one time for each organization, pacing the calls and handling any 429.
4. Record which organizations return a 200, and save the `evaluated_at` of the first 200 for each. That value marks your first run for the organization.
5. Mark an organization as not read on this run if it returns a 404, which happens on every run when the endpoint does not serve it. Do the same if its calls still fail after your retries. Never treat a failed call as a change.
6. Apply the set-aside rules, then keep the newest remaining attestation activity by `created_at` for each control.
7. Look up each control's single row in the decision table to get Match, Expected, or Look into.
8. Hold each Look into until the next run that reads the organization shows it again. Runs that did not read the organization are ignored: they do not count and do not restart the wait.

Step 8 has exceptions. Row 6, where the Security posture page may show a failing check as Passed, needs action at once. Rows 10 and 11, where your store lacks an activity, follow the placeholder rules instead.